The `delete` method for Claude Tag domain entries in the Anthropic Python SDK removes one rule that allows or blocks Claude's requests to a host. Its positional argument is the entry's `apr_` ID, and `bundle_id` carries the Bundle's `capp_` ID:

```python
client = anthropic.Anthropic()

deleted = client.beta.organization.claude_tag.bundles.domains.delete(
    "apr_01Tk7mWb4XcQ9dF2yLs8Vn3e",
    bundle_id="capp_011CZkZjLP1cWxj5EtMmdgbq",
)
```

The call belongs to the beta Claude Tag API for Claude Enterprise organizations. Whichever kind of entry is removed, Claude's network access can become wider, because the environment might permit what the entry stopped.